A local news site hosts everything on Google Cloud and wants Claude to suggest headlines. The engineer writing the requirements file finds two Google-related install options and can't tell which one applies.

The answer depends on which offering the site uses, because the Anthropic Python SDK has a separate client and extra for each. Claude Models on Google Cloud (Google managed) uses `AnthropicVertex`:

```bash
pip install "anthropic[vertex]"
```

```python
from anthropic import AnthropicVertex
```

Claude Models on Google Cloud (Anthropic managed) uses `AnthropicGoogleCloud`, which is in beta:

```bash
pip install "anthropic[google_cloud]"
```

```python
from anthropic import AnthropicGoogleCloud
```

So `vertex` pairs with the Google managed offering and `google_cloud` pairs with the Anthropic managed one. Both classes are included in the base `anthropic` package.